Launch day is near for a tenant-messaging tool, and the developer has been typing each pilot landlord's email address into a list so that they can connect their Claude organizations. That won't work for hundreds of landlords.

The list is meant for testing. In Linked billing (Claude Platform OAuth, beta), only people on the OAuth app's **Test users** list can link the app until it is live. You first try the flow on a test customer, a second Claude organization of your own, approved by someone with its Admin or Billing role.

Confirm in the Claude Console that the test customer's profile shows **Linked** and that the billed request landed on the test customer's Linked platforms page. When that test works, publish the app so that real customers can link it. Claude Platform OAuth is prerelease software whose behavior can change, and it might not suit production use.